**Post-incident review: a setup rerun behind a newly intercepting proxy**

*Background.* A Claude Enterprise MCP tunnel runs on Docker Compose on two hosts. The setup component created the tunnel's certificate authority (CA) using a setup token, a credential whose holder can add or revoke a CA on the tunnel, and that token was revoked afterward. Months later the network's HTTP forward proxy began intercepting TLS, with the tunnel client's connections exempted.

*What went wrong.* The team reasoned that with no live setup token, no image needed the forward proxy's CA. A later setup run failed.

*Cause.* An install whose CA came from the setup component stays a setup-token install after revocation, and a later setup run can fail without the forward proxy's CA. Every setup-token install behind an intercepting proxy needs that CA in `tunnel-gateway`, the image that runs the setup component and `mcp-proxy`. Only an install with its own certificates and no setup token can leave that image alone. Because the added trust lets the forward proxy read tokens, the fix stopped at that one image.

*Repair.* In the directory holding the CA certificate and the Dockerfile that copies it in, the team ran the command below with three substitutions besides the verified digest: its hosts' platform for `linux/amd64`, its registry for `registry.example.corp`, and a tag that no earlier build had used.

```bash
docker build --platform linux/amd64 --build-arg IMAGE=us-docker.pkg.dev/anthropic-public-registry/images/tunnel-gateway@<gateway-digest> \
  -t registry.example.corp/tunnel-gateway:<chart-version>-1 . &&
  docker push registry.example.corp/tunnel-gateway:<chart-version>-1
```

In `.env`, `PROXY_IMAGE` was set to the rebuilt image in the form `<repository>@<digest>`. The sibling variable `TUNNEL_CLIENT_IMAGE`, which takes a rebuilt `tunnel-client` image in the same form, was left unchanged. Both hosts were signed in to the registry, since each host needs that sign-in.